Trusting a customer issuer is a one-time step per customer for operators whose authorization server accepts Claude Managed Agents workload authorization grants (beta, by request). The customer issuer is the Anthropic URL that identifies the organization running the agents. Obtain it from the customer through a channel where you can confirm who they are, make sure it begins with `https://identity.anthropic.com/issuers/`, and save the whole URL with that customer's account or accounts.